**Four mistaken assumptions about isolation in EFS on Google Cloud**

Enterprise Frontier Safeguards (EFS), in beta and called Preview by Google Cloud, lets a platform serve Claude to its end customers while retained prompts and responses stay in the platform's own bucket. These corrections apply to Claude Models on Google Cloud (Google managed).

**"A dedicated workspace keeps EFS traffic separate."** That describes Claude Platform. On Google Cloud the separation comes from the platform's Google Cloud project.

**"Every end customer gets separate storage."** Each gets a separate user profile, but everyone in the project shares its bucket and encryption key for a given region. Suppose customers A and B send requests to `us` while customer C uses only `eu`, with a different bucket and key. An outage of the `us` bucket reaches A and B and leaves C alone.

**"Disabling our key only locks the stored records."** A platform can optionally supply its own encryption key, and losing it stops traffic too. Within about an hour of the key becoming unavailable, requests from the end customers who use it can be refused. This extends to any Claude model, not only those that EFS covers, and it lasts until the key works again.

**"Our proxy can forward the profile header as received."** The `anthropic-user-profile-id` header carries the end customer's user profile ID on every request, so that an issue with one end customer can be isolated from the others. A platform that forwards incoming headers must overwrite it. With an SDK the value comes from a parameter, which the Python SDK names `user_profile_id`.